`platform_webhook_endpoint_updated` and `platform_webhook_endpoint_deleted` are two activity types in the Claude Compliance API feed, `GET /v1/compliance/activities`. The first means that a webhook endpoint's configuration was updated, and the second means that a webhook endpoint was deleted. Each object includes `webhook_endpoint_id`, the tagged ID of the endpoint (for example "wep_01HX..."), plus an optional, nullable `workspace_id`.